**My understanding is that each Mythos model gets async tools on just one of the two Bedrock offerings. Is that true of Claude Mythos 5.1?**

That holds for Claude Mythos 5 and 5.2, but Claude Mythos 5.1 is listed on both Amazon Bedrock and Amazon Bedrock (bedrock-runtime). On bedrock-runtime, async tools work through InvokeModel only, not Converse, and aren't available in AWS GovCloud.

Async tools, which let an application mark a slow Messages API tool call as running and send the result later, also work with Claude Mythos 5.1 on the Claude API, Claude Models on Google Cloud (Anthropic managed and Google managed), and Microsoft Foundry (hosted on Anthropic). The model is not listed for Claude Platform on AWS or Microsoft Foundry (hosted on Azure).